**Q: I'm new to administering Claude in our Slack workspace. There's a public channel I'd like to prepare, but nobody has added Claude to it yet. How would I even find it, and when would my settings kick in?**

Open the admin settings for Claude Tag and search for the channel. With the beta that Anthropic announced on Oct 20, 2026, that search finds any public Slack channel, including one that Claude hasn't joined. You can set Claude up for the channel right there. Your settings take effect later: they apply once someone adds Claude to the channel in Slack. Configuring the channel and adding Claude to it are therefore two separate steps, the first in Claude Tag's admin settings and the second in Slack.